**`platformOverrides` in `managedMcpServers`**

`managedMcpServers` was changed in Claude Desktop v5.1231.0 (2026-11-10) for third-party (3P) deployments so that a local server can leave out its own `command`. The condition is that its `platformOverrides` names only `win32`, `darwin` or `linux`, each with a `command`. A server written this way runs only on the named systems. All devices must be updated first: older versions drop such a server, and they block plugins' MCP tools if dropping it empties the list.